**Prerequisites for the Anthropic Terraform provider?**

*What do I need installed before I start? Also, does my Anthropic organization need anything special?*

Two tools are required for the Anthropic Terraform provider, which is in beta:

- Terraform 1.11 or later.
- The `ant` CLI, the command-line tool whose `ant auth login` command signs you in at a terminal.

A third requirement depends on what you plan to manage. For Managed Agents resources, such as an agent (`anthropic_beta_agent`) or an environment (`anthropic_beta_environment`), your organization must have access to Claude Managed Agents. If your machine has a Terraform release older than 1.11, upgrade it before you write your first configuration.